The default 5-minute cache lifetime on the Claude API is strictly cheaper than the 1-hour option for continuous traffic and for agent loops whose turns generate in well under 5 minutes. Under those patterns each request reads the shared prefix and refreshes the entry before it can expire. Switching to `"ttl": "1h"` would gain no extra hits and would only bring the doubled cache write price, 2× base input price against 1.25× for the 5-minute TTL (time-to-live).

```json
"cache_control": {"type": "ephemeral"}
```